Accepting the EFS and Enterprise Data Controls terms on Claude Platform gives an organization both offerings named in them. One is Enterprise Frontier Safeguards (EFS), in beta: Zero Data Retention for eligible organizations, which requires a bucket they own. The other is Enterprise Data Controls, which allows a customer-managed key or turning off Anthropic Human Review on Anthropic-managed storage. Acceptance gives EFS access only to organizations that don't process protected health information, and a Business Associate Agreement with Anthropic doesn't change that.